The `x-api-key` header carries the Enterprise Admin API key in a cURL request to the Spend Limits API, the Claude Enterprise API for per-member spend limits. It has to be accompanied by the `anthropic-version` header, which the author of the cURL command adds by hand. With the SDK or the `ant` CLI, that second header needs no attention, because both tools send `anthropic-version` automatically.